# Questions about Claude Tag federated connections in shared Slack channels

Federated connections are the gateways, AWS roles, Google Cloud identities, and authorization servers that admins connect for Claude Tag and place in bundles.

**Which channels can make one fail?**
Three kinds can: a channel with a Slack guest in it, a Slack Connect channel shared with another company, and a channel shared across workspaces of an Enterprise Grid.

**What do the errors look like?**
Two examples arrive as HTTP 502: `injection failed: this connection isn't available in this channel`, and a reason containing `no identity token was issued`. Two arrive as HTTP 403: `denied by policy: proxy-supplied org credentials, header values, and re-routing are not available to channel-scoped sessions`, and a reason opening with `request blocked: no rule`.

**Our channel has no guests and appears in one workspace. Why is it affected?**
It may have been created at the Enterprise Grid organization level. Such a channel counts as shared across workspaces regardless of how many it appears in. Under **Channel only**, channel-only access applies in a cross-workspace channel without any guest, and that can stop the connection.

**Does `request blocked: no rule` prove the channel is the problem?**
No. Claude Tag gives that same reason when the host isn't allowed.

**The bundle is attached directly to the channel. Why does our routine still fail?**
Direct attachment doesn't guarantee success for a routine in Slack Connect, or in a channel with a guest under **Channel only**. If the refusals continue, set the routine up in a channel that isn't shared and has no guests, and attach the bundle directly there.